# Claude Desktop managed configuration: keys added in late December 2026

Each managed setting in Claude Desktop has two forms. The MDM key name is used for plist or registry deployment, and the JSON path is used for local-file or bootstrap remote configuration. The two often differ, because the JSON form groups keys under a parent object.

Version 20.3155.1 (2026-12-24), whose notes also covered 20.3155.0 from earlier that day, introduced three boolean keys:

| MDM key | JSON path | Purpose |
| - | - | - |
| `skipApprovalsEnabled` | `workspace.skipApprovalsEnabled` | Allow "Skip all approvals" mode |
| `artifactsDeviceAccessEnabled` | `artifacts.deviceAccessEnabled` | Allow artifacts to use devices |
| `artifactsEmbeddedVideosEnabled` | `artifacts.embeddedVideosEnabled` | Allow embedded videos in artifacts |

Version 20.10192.0 (2026-12-29) added seven more:

| MDM key | JSON path | Type | Label |
| - | - | - | - |
| `rateChatsEnabled` | `otlp.rateChatsEnabled` | boolean | Rate chats |
| `deniedModels` | `models.deniedModels` | string array | Disabled models |
| `mcpAppWidgetsEnabled` | `mcp.appWidgetsEnabled` | boolean | Interactive content |
| `incognitoChatsEnabled` | `workspace.incognitoChatsEnabled` | boolean | Allow incognito chats |
| `locationMetadataEnabled` | `workspace.locationMetadataEnabled` | boolean | Location metadata |
| `managedProjects` | `workspace.managedProjects` | object array | Managed projects |
| `builtinBrowserSignInCodesEnabled` | `builtinBrowser.signInCodesEnabled` | boolean | One-time sign-in codes |

Two releases from the same week left managed configuration untouched: v20.3155.2 (2026-12-28) and v20.10192.1 (2026-12-29). An administrator tracing when one of these keys first shipped should therefore look to v20.3155.1 or v20.10192.0, not to the patch releases that followed them.